**Reading cache counts in each SDK language**

Getting the number of tokens read from or written to the prompt cache takes a different form in each Claude Agent SDK language. A Python program does a dictionary lookup, usually with a default of 0, because the counts are keys in `ResultMessage.usage` (an optional field that may be `None`). A TypeScript program reads typed fields, because they are declared on the `Usage` object.

```python
message.usage.get("cache_read_input_tokens", 0)
```

```typescript
if (message.type === "result") {
  console.log(message.usage.cache_read_input_tokens);
}
```